**Clipped dropdowns and stacking conflicts in Claude**

A dropdown cut off at the edge of its container, or a popover panel whose z-index clashes with the host interface, is a known risk for interactive UIs displayed inside a Claude conversation. Context menus carry the same risk. For this reason, Anthropic's MCP App design guidelines steer developers toward controls that stay visible, such as toggles, inline options, and segmented buttons, and list menus and popovers as something an MCP App should leave out.